Paying a second model's rates was the cost of getting a refused Claude Fable 5 request run again on that model, an option announced on June 9, 2026. The re-run did not happen by default, so developers had to opt in. Availability was limited to a beta on the Claude API and Claude Platform on AWS, and requests sent through the Message Batches API could not use it. The parameter that enabled this re-run on a different model was `fallbacks`.